A `Read(…)` rule in `disabledBuiltinTools`, the `blockReadsOutsideWorkingDirectories` key, and the sandbox for shell commands each limit what Claude can read in Claude Desktop Code sessions, and an administrator should not rely on any of them alone. Each has gaps: the rule covers shell commands only in part, users can re-open paths under the block in their own Claude Code settings, and hooks that run a command and local MCP servers run outside the sandbox. Files that must stay secret belong in a place where the user's OS account can't read them.